**Rendering lesson content on Word and on the canvas**

Sizing writing space and setting row heights are jobs a renderer does by itself on the Word path of Anthropic's k12-lesson-differentiation skill, where the lesson file is turned into documents one block at a time. When Claude Docs or Design pages are made instead, Claude is told to handle those jobs on the canvas and to draw each block in whatever way suits the page. This works because room to write (`workspace`), a grid students complete (`fill_table`) and a blank in a sentence (`fill_in`) are entries in a content inventory, not a layout. The file holding that inventory is `differentiation.json`.